# Support ticket: "I have an API key, so why won't the `ant` examples run?"

**Reported by Dana.** I authenticate to the Claude API with a key and skipped the CLI sign-in. My SDK code works, but the CLI examples in the Agent Skills quickstart don't, because my shell has no `ant` command.

**First reply.** The key is a credential, and `ant` is a program. Choosing API key authentication doesn't remove the need to install the CLI if you want to run the CLI examples. Pick one route: `curl -fsSL https://platform.claude.com/install/ant.sh | sh` on macOS, Linux or WSL, `brew install anthropics/tap/ant` on macOS, or a build from source with Go 1.26.11 or later:

```bash
go install github.com/anthropics/anthropic-cli/v2/cmd/ant@latest
```

**Dana.** I used Go. The install finished, and the shell still can't find `ant`.

**Second reply.** `go install` writes the binary to `$(go env GOPATH)/bin`. If your `PATH` lacks that directory, append it:

```bash
export PATH="$PATH:$(go env GOPATH)/bin"
```

**Dana.** That found it. Do I have to hand my key to the CLI separately?

**Third reply.** No. The CLI picks up `ANTHROPIC_API_KEY` from the environment automatically, the same way the SDK does. Check how you set the variable, though. This command covers only the shell session in which you type it:

```bash
export ANTHROPIC_API_KEY="sk-ant-..."
```

A terminal window that you open later won't have the key from that command, so run it there too, or configure the variable for every new shell.

**Status:** resolved.